Access errors and settings and channel errors are two groups of error codes in the Claude Tag API (beta, Claude Enterprise organizations only), and each maps to an HTTP status:

| Group | Status |
| --- | --- |
| Access errors | `403` |
| Settings and channel errors | `400` |
| `environment_not_found`, the exception in the settings and channel group | `404` |

The code, when present, arrives in `error.details.error_code`. If a response carries a code that isn't in the documented list, handle it according to its HTTP status.